**Q: A coworker keeps recommending Claude Code. In a couple of sentences, what is it?**

Claude Code is an agentic coding tool from Anthropic. "Agentic" means that it takes actions toward a goal instead of only answering questions. In practice it does four things: it understands your codebase, edits your files, runs commands, and integrates with the developer tools you already use. The purpose is to help you get work done faster. If you describe a task in your project, Claude Code can read the relevant code, make the changes, and run commands as part of finishing the job.